Token Weather, the Claude Code mod that forecasts context-window use above the prompt, can be tried for a single session. Clone the anthropics/claude-code-playground repository, move into the mods folder, check the plugin, and then start Claude Code with the plugin directory. The mod needs Claude Code 2.1.287 or later and a terminal.

```bash
git clone https://github.com/anthropics/claude-code-playground.git
cd claude-code-playground/claude-code/mods
claude plugin validate ./token-weather
claude --plugin-dir ./token-weather
```

After that, work as normal and the band updates after each turn.